A whole JSON Web Key Set (JWKS) can become unusable for Claude Platform OAuth (beta) because of one entry: a signing key published without a key ID. A second mismatch to check is a key whose declared `alg` differs from the algorithm used to sign the client assertion, the JWT that authenticates the app. Both rules center on `kid`, which all signing keys must carry and which the assertion's header uses to point at a key in the set.